**My weather function needs a city. How does Claude learn that, and where do I find the city it picked?**

You declare arguments in one place and read them from another. In a Claude Messages API request, the tool's definition has an `input_schema` that lists its arguments:

```json
"input_schema": {
  "type": "object",
  "properties": {
    "location": {"type": "string", "description": "City name"}
  },
  "required": ["location"]
}
```

This declares one string argument, `location`, and marks it as required. When Claude calls the tool, the response contains a `tool_use` block, and the values Claude chose are in that block's `input` object. For the question "What is the weather in Paris?", the block can carry `"input": {"location": "Paris"}`, using the key that the schema declared under `properties`.